**Which Messages API web tool options will I lose if I move my research bot to Managed Agents?**

Three of them: `max_uses`, `citations` and `cache_control`. None is available on the `web_search` and `web_fetch` entries of the agent toolset in Claude Managed Agents (beta, header `managed-agents-2026-04-01`), so leave them out of the agent's configuration.

Besides `enabled` and `permission_policy`, those entries accept the following:

- `allowed_domains` or `blocked_domains` on either tool, with one list per entry
- `max_content_tokens` on `web_fetch`, a positive integer that caps the fetched page content included in the context
- `user_location` on `web_search`, which localizes results and has the same fields as the Messages API parameter

Note that `max_content_tokens` limits content size and is not a count of tool calls.